Someone might want the arguments on both sides of an unsettled legal question, or the governing standard in a jurisdiction, or a claim's elements and defenses. They might ask how courts have ruled, which authority supports or challenges a position, or how a doctrine, statute or regulation is interpreted and applied. Such questions can be answered from caselaw, statutes, regulations, administrative materials, secondary sources, Practical Law documents and Current Awareness materials such as JD Supra. They are the intended use of the CoCounsel Legal plugin's Westlaw Deep Research skill, `cocounsel-legal:deep-research`.